Choosing Hosted on Azure over Hosted on Anthropic, or the reverse, doesn't remove either company's terms for Claude in Microsoft Foundry. Use of Foundry is subject to Microsoft's terms in both cases. The calls to Claude are, in both cases, subject to Anthropic's data use terms as well.